**After exporting the variables: launching the poller**

With `ANTHROPIC_ENVIRONMENT_KEY` and `ANTHROPIC_ENVIRONMENT_ID` exported on a Linux host, one long-running process can serve a Claude Managed Agents self-hosted environment (beta, Claude API) until it is stopped. It needs a working directory made in advance. Matching Anthropic's cloud sandboxes, which hold skills and repositories in `/workspace`, is the choice on Linux, and giving no directory flag means the current directory is used. The command for this always-on worker is `ant beta:worker poll`:

```bash
sudo mkdir -p /workspace && sudo chown "$USER" /workspace
ant beta:worker poll --workdir /workspace
```